Whether a Claude Code session on an API key has zero data retention (ZDR) comes down to the organization that the key belongs to. A pay-as-you-go key from a Commercial organization is covered if that organization has the ZDR arrangement for the Claude API, because ZDR is enabled organization by organization. That arrangement is called Legacy ZDR. It is distinct from the offering for Claude Code on Claude Enterprise, and it exempts productivity data when Claude Code's metrics logging is enabled.